The trial of an AI coding tool went well at a game studio, and its CTO has drafted a schedule that adds one team per month. Teams at the bottom of the list are already grumbling about the wait.

Anthropic's guide "Scaling agentic coding across your organization" recommends a different launch for Claude Code. Rather than a phased rollout that leaves teams waiting their turn, it suggests uniting the organization with a kick-off hackathon. The pilot users, the developers who tried the tool first, become mentors who share prompts and techniques while everyone learns together.

According to the guide, this creates network effects that accelerate adoption and organic learning. It also jokes that ordering pizzas earns bonus points for staving off hunger and driving participation. The CTO drops the monthly schedule and asks the pilot users to mentor at the event.